**`Debug log not written to <path>` in Claude Code**

`Debug log not written to <path>` tells you that Claude Code did not write its debug log to the location shown in place of `<path>`. The message includes its own fix, so follow what it says. One such fix is restarting Claude Code with a different path passed to the `--debug-file` flag.

```bash
claude --debug-file <different-path>
```